**Category definitions as a Claude moderation strategy**

"Define topics and provide examples" is an advanced strategy for content moderation with the Claude API, meant for complex scenarios where standard prompt engineering may need supplementing. Unsafe categories are the kinds of content an application prohibits. Instead of only listing their names, the prompt also gives a definition and related phrases for each one. Under this approach, the bare label `Privacy` becomes "Privacy: Content that contains sensitive, personal information about private individuals."